`/incident` starts an incident response workflow in Anthropic's knowledge-work engineering plugin. The workflow's stages are triage, communicate, mitigate and write postmortem. In practice the command triages severity, drafts communications, tracks the timeline, and generates a postmortem once the incident is resolved. A short description of the problem goes after the command:

```
/incident The payments service is returning 503s
```